**I'm new to buying AI tools for my company, and legal asked me what say we'd have over our own data on Claude Enterprise. What can we actually control?**

Anthropic lists three data controls for Claude Enterprise. The first is custom data retention. The second is customer-managed encryption keys, meaning that your organization manages the encryption keys. The third is US-only inference, where inference is the step in which the model processes a request and produces a response. Separately from these controls, Anthropic states that your inputs and outputs are not used to train its models by default, and it points customers to its Trust Center to review its data practices.